**Q: Our Claude Code self-hosted runner is a Linux box without `gh` installed, yet sessions can run `gh api`. How is that possible, and can I disable it?**

Claude Code 2.1.326 (November 16, 2026) changed self-hosted runner sessions on Linux and macOS that have no `gh`: they got a built-in `gh api` by default. It goes via Anthropic, which adds their GitHub sign-in, if there is one. That built-in command is what your sessions are using. To turn it off, use this option:

```
--use-anthropic-gh false
```

The default applies under two conditions: the session runs on Linux or macOS, and it has no `gh`.